**Q: My skill is about to show a staleness warning and I haven't had time to recheck the law. Isn't it better for users if I just move the date forward for now?**

It is worse, according to the freshness guide for the legal-builder-hub plugin in Anthropic's claude-for-legal repository. The `last_verified` field in `SKILL.md` frontmatter records when an author last confirmed that the skill's bundled references match their sources. The guide says that a skill that keeps bumping this date without actually re-verifying is worse than one that lets it go stale.

Its reasoning concerns what each date tells the user: "The stale date is honest about what the author did. The bumped date is a claim the user relies on."